A veterinary clinic's follow-up assistant, written in Ruby, forwards pet owners' messages to a Claude Managed Agents (beta) session as plain hashes. During the upgrade to Ruby SDK v2, which uses API version `2026-10-21`, the maintainer drafts a cleanup commit that strips every fixed label such as `"text"` from those hashes, assuming that the library now adds them.

That commit should be dropped. Ruby SDK v2 removes the enums of required fields that could hold only one value, but hash requests don't change. The event and each content block still need their `type`:

```ruby
client.beta.sessions.events.send_(
  session.id,
  events: [{type: "user.message", content: [{type: "text", text: "Hello Claude!"}]}]
)
```

The default for `type:` applies when building a model instance, such as `Anthropic::Beta::Sessions::BetaManagedAgentsTextBlock.new(text: "Hello Claude!")`. PHP follows the same rule: in the PHP SDK for `2026-10-21`, requests written as arrays are unchanged and still need their `'type'` key.